**Q: We connect our ERP and warehouses to Pipe17. Am I right that Claude can read more than just orders once the Pipe17 connector is added?**

A: Yes. The connector's Claude marketplace listing says Claude reads eleven kinds of data in your Pipe17 account: orders, shipments, fulfillments, inventory, products, customers, locations, integrations, routing rules, automations and exceptions. Pipe17 is an order management system for brands and third-party logistics providers (3PLs), and the data Claude reads there comes from the systems you have connected to it: your sales channels, ERPs (enterprise resource planning systems), warehouses and 3PLs. So information that your ERP and warehouses supply to Pipe17 is part of what Claude reads, limited to what your own Pipe17 user can see.